`autoModeRules` in Claude Desktop on 3P (third-party mode, since version 6.28899.2) is one of several sources of Auto mode rules. Its lines join the app's own rules, the user's rules and those in the device's Claude Code managed settings. Among the lines, an `allow` entry can overrule a `soft_deny` entry, which blocks an action unless the user asked for it. An `allow` entry can never overrule a `hard_deny` entry, which blocks an action even when the user asked for it.